The numbers don't match on a wedding planner's MacBook: the desktop measures 1280x800 in the coordinates the mouse library uses, yet every saved capture is 2560x1600. The developer of her seating-chart agent suspects a bug in his capture code.

This is normal for macOS Retina displays, which take screenshots at a device pixel ratio of 2, doubling the logical resolution. It matters for Claude's computer use tool because coordinates come back in the pixel space of the screenshot that was sent. There are two ways to line things up: downscale each screenshot by 2x before sending it, or halve the returned coordinates before issuing the click. Here the first option suits, since 2560x1600 also exceeds the 4,784 visual-token limit for `computer_toolset_20260801` models such as Claude Opus 5.5. At 1280x800, the image and the mouse share one coordinate space.